A developer who hits a bug in one of the Model Context Protocol (MCP) SDKs or tools should open the issue where that SDK or tool is kept, in its own repository. If the defect is a confusing passage, a typo or a bug in the specification or docs, the issue goes to the MCP specification repository. Vulnerabilities are the exception to both cases: MCP handles them through private vulnerability reporting, not through an ordinary issue.